Anthropic bills you, not your customer, when a Claude API request slips out with your API key in place of the customer's OAuth access token and carries only the `anthropic-user-profile-id` header. The same is true if it carries no billing guard at all. In Linked billing (Claude Platform OAuth, beta), the outcome changes once the header is joined by `bill_to: "user_profile"` in `billing_policy`, sent with the `user-profiles-billing-2026-10-01` beta header. Such a request then either fails or is charged to the customer named in the header.